**Porting note: one permission check, several SDK languages**

A team that runs custom tools for Claude Managed Agents (beta) in a Python service is adding services in Go and Java. A custom tool is executed by the application, so every service must respect the permission outcome attached to each call. The rule is the same in every language, but the field name changes.

| Where | Field name |
| --- | --- |
| API | `evaluated_permission` |
| Java, PHP | `evaluatedPermission` |
| C#, Go | `EvaluatedPermission` |

Each port reads that field before executing anything and takes one of these paths:

- For `allow`, execute the tool and return its result.
- For `ask`, hold the call until it has been approved or denied.
- For `deny`, leave the call unexecuted.

A fourth case sits outside the field's values. If the call closed before the service got to it, for instance because the session was interrupted, the service skips it too.

The `ask` path deserves attention during a port. The decision travels as a `user.tool_confirmation` event whose `tool_use_id` is the event ID of the call (`toolUseId` in Java, `ToolUseID` in Go). Execution follows only when the application's answer was an approval.

The Go service does not have to implement the branching by hand. The SDK tool runners handle it from Go SDK 2.17.0 onward, as they do from Python SDK 2.16.0 and TypeScript SDK 1.16.0. Even with a tool runner, the service keeps its code for confirming `ask` calls, because that step stays with the application.